**Questions and answers on BioKEA's biodiversity stack and Claude**

*Who built BioKEA's biodiversity discovery stack, and what part did Claude play?*
A scientist-founder built it. Claude, Anthropic's AI model, was the primary coding partner for the work, which covered the full stack. The account comes from a Code with Claude session, "Claude can code, experts still matter: building BioKEA's biodiversity stack".

*Which pieces of software did the stack include?*
According to the session's description, there were citizen science games, internal tools, dashboards for analysis, and a pipeline running from sample to publication.

*If Claude was the main coding partner, what role does the session see for experts?*
It argues that their taste and their domain judgment become "the real leverage." Domain judgment means the ability to make sound decisions within a field of expertise. The session ties this argument to a specific circumstance, which it phrases as "when generation is cheap."

*Is the session only an argument about expertise?*
No. Alongside that thesis, it covers the patterns that worked as the scientist-founder built BioKEA's software with Claude.

*How do the two halves of the title relate to the content?*
The first half, "Claude can code," corresponds to the build itself: the sample-to-publication pipeline, the analysis dashboards, the games and the internal tools, made with Claude as primary coding partner. The second half, "experts still matter," corresponds to the session's claim that taste and domain judgment supply the leverage under cheap generation.